A test suite, a build and a job on another system have one property in common: each can run for minutes before there is anything to report. When such work is exposed to Claude as a custom tool on the Messages API, the application can answer the call straight away, let Claude continue, and supply the result when it is ready. Tools with run times on that scale are the intended use of the async tools feature.